Having already decided to put an LLM behind its help chat, a ferry operator must now choose one. Passengers ramble, combine questions about dogs, bicycles and missed connections in a single message, and write in many languages.

Anthropic's customer support agent guide names three considerations for choosing Claude over other LLMs:

- Natural, nuanced conversation is a priority. Claude's language understanding allows more natural, context-aware conversations that feel more human-like.
- Queries are often complex and open-ended. Claude can handle a wide range of topics without scripted responses or extensive programming of permutations of user utterances.
- Multilingual support must scale. Claude can converse in over 200 languages without separate chatbots or extensive translation processes for each supported language.

The operator's developer can check real passenger messages against these three points. If they apply, one Claude chatbot can be planned in place of a bot per language.